**Separate identity provider (PKCE) mode**

Separate identity provider (PKCE) is one of the authentication modes for a Claude Desktop bootstrap server, the HTTPS endpoint that returns a user's configuration. In this mode the app runs an OAuth authorization-code grant with PKCE in the system browser. It suits organizations whose users sign in through an existing OIDC provider: Microsoft Entra ID, Okta, Ping, or another provider that doesn't require a client secret. Two MDM keys select it, `bootstrapUrl` and `bootstrapOidc`.